**Two servers changed storage, and only one lost its older files. Why?**

*Both run self-hosted Claude Managed Agents with the Files API. One moved from bucket to bucket and is fine. The other left a local directory and now fails on anything old.*

The type of the earlier store explains it. Files never leave the first store that held them, and the server treats the two kinds differently after a change. An earlier bucket remains readable, provided that the server still has access to it, so your first server carries on. Files in an earlier directory return a `500` error until the store is changed back, which is what your second server shows. The Files API is in preview on self-hosted servers, and the earlier store should be kept in either case.